**I'm confused. The check on my PR says Claude found issues, but I scrolled through the whole diff and there isn't a single comment. Where did they go?**

Open the pull request's **Checks** tab in GitHub and select **Claude Code Review**, the check run that Claude Code's Code Review feature creates. It contains a severity table listing the findings, each with its file, line, and summary. That table also includes findings whose inline comment GitHub rejected, so an issue can be listed there even though nothing appears on the diff.

Findings can also surface as annotations in the **Files changed** tab, or in the **Conversation** tab as a whole-file comment or under an **Additional findings** heading in Claude's review.